**What can be done with an existing organization invite in TypeScript**

Given an invite's ID, the Anthropic TypeScript SDK offers two operations on that organization invite: looking it up and deleting it. There is no update call for editing it. Deletion is a DELETE request that produces an `InviteDeleteResponse`, made with `client.organization.invites.delete`. The lookup is a GET request that produces an `OrganizationInvite`, made with `client.organization.invites.retrieve`. Both requests target /v1/organizations/invites/{invite_id}, and neither uses a params object.

```
// DELETE /v1/organizations/invites/{invite_id}
client.organization.invites.delete(inviteID)

// GET /v1/organizations/invites/{invite_id}
client.organization.invites.retrieve(inviteID)
```